# Connecting to an MCP server from Ruby

A Model Context Protocol (MCP) client written with the Ruby `mcp` gem reaches a server script in three stages: it decides how to launch the script, it connects over stdio, and it asks which tools the server offers. The MCP client tutorial for Ruby puts all three in one method, `connect_to_server`.

```ruby
def connect_to_server(server_script_path)
  command = case File.extname(server_script_path)
  when ".rb"
    "ruby"
  when ".py"
    "python3"
  when ".js"
    "node"
  else
    raise ArgumentError, "Server script must be a .rb, .py, or .js file."
  end

  @transport = MCP::Client::Stdio.new(command: command, args: [server_script_path])
  @mcp_client = MCP::Client.new(transport: @transport)
  @mcp_client.connect

  tool_names = @mcp_client.tools.map(&:name)
  puts "\nConnected to server with tools: #{tool_names}"
end
```

The launch command depends only on the file extension that `File.extname` returns. Ruby scripts run under `ruby`, Python scripts under `python3` and JavaScript files under `node`. A path with any other extension ends in an `ArgumentError` before a transport is built.

Two objects make up the connection. `MCP::Client::Stdio` is the transport, and it takes the command plus an `args` array that holds the script path. `MCP::Client` receives that transport through its `transport:` keyword, and calling `connect` on it opens the connection.

Once connected, the client exposes the server's tools through `tools`. The method above prints only their names. When the tools are offered to Claude, each one becomes a hash of its name, description and input schema:

```ruby
available_tools = @mcp_client.tools.map do |tool|
  { name: tool.name, description: tool.description, input_schema: tool.input_schema }
end
```